In Anthropic's `k12-lesson-plan-creation` skill, the full packet is the default answer to the draft offer, the question asking whether a teacher wants the classroom-ready documents or a quick draft first. Only two kinds of reply get the draft: one that selects the draft option and one that asks to see the draft. For every other reply, Claude is to run Step 2 (Ground in standards) and Step 3 (Build the lesson) and go straight to Step 5 (Output).